# Reply to a colleague: "We're on Legacy ZDR. How do we start using our bucket?"

Hi Priya,

Your Cloud Storage bucket passed its test, so the remaining step for Enterprise Frontier Safeguards (EFS, in beta) is tying it to a workspace. Since you use Claude Models on Google Cloud (Anthropic managed) and have Legacy Zero Data Retention (ZDR), the order matters.

First, talk to your Anthropic account team. On that platform, a Legacy ZDR organization's Sealed Safety Data might go to Anthropic-managed storage at first. Raise your growth plans in the same conversation if you want several buckets or many workspaces. Anthropic caps both, and past a cap data stops short of the bucket while the Claude Console reports no error.

In the Console, don't reuse an existing workspace. Create a new one, and select the **Enterprise Frontier Safeguards** card and your bucket as you create it. The card and bucket settings are the ones on a workspace's Data retention page: choose the card, pick the bucket under **Sealed Safety Data storage**, pick one under **Safety Case and Transcript storage**, then save. Your platform requires that second choice, and the save fails without it. If the setting isn't on the page, contact the account team before saving.

You also asked how the Admin API treats Legacy ZDR. Attaching a bucket to a workspace on Legacy ZDR moves that workspace to EFS. When the request fails with a `message` saying the workspace can't move to your own storage, send a Create Workspace request that carries the same `inference_data_privacy` settings. The result is an EFS workspace with the bucket attached, even in a Legacy ZDR organization. A response of `workspace_created_incomplete` means that the workspace exists, so don't resend the request.

Regards,
Tomas